A volunteer at a community nonprofit has no training in epidemiology, yet she has been asked to summarize how health across the population is changing for a grant application. She wonders whether a public health data plugin is meant only for specialists. The Claude marketplace listing for PopHIVE Public Health Data describes its intended audience this way: "Perfect for epidemiologists, public health researchers, policy makers, and anyone analyzing population health trends." Three professional groups are named, and the fourth category is defined by the task, with no job title attached. Since her work is analyzing population health trends, she falls within the audience that the listing describes. The plugin gives access to PopHIVE's public health datasets, which the listing attributes to Yale School of Public Health.